Path A, in the quote-build skill of Claude for Manufacturing, marks a quote line with text specifications and no drawing. A line is path A when the intake form line's `geometry_path` is `A`, or when its geometry estimate has `geometry_path` equal to `A` or `origin` equal to `built_from_text`. Every dimension was read from text and no tolerance came from a drawing, so the price is a rough order of magnitude (ROM), never a firm quote. The internal sheet and the customer document both say so, in different words.